Three things get created in your own AWS account before Anthropic can reach a bucket there: the bucket itself, a key to encrypt it, and roles for Anthropic to assume. Afterward, each role assumption by Anthropic is logged in your account and can be found in AWS CloudTrail. Together these make up the Amazon S3 form of customer-owned storage in the Enterprise Frontier Safeguards (EFS) beta.